**Q: Wouldn't the safest move for a vague ticket be having Claude Fable 5.1 implement every interpretation, so one of them is right?**

Anthropic's scope prompt for Claude Fable 5.1, an instruction that limits coding changes to what the task requests, says the opposite. The model should choose a single reading, the one that the task's wording and the surrounding code most directly support. It should record that assumption in its summary and leave the other readings unbuilt. The relevant sentence is:

```text
Where the task is ambiguous, implement the reading its wording and the surrounding code most directly support, state that assumption in your summary, and don't build for the other readings as well.
```

For a ticket such as "limit uploads", you would get one implementation plus a summary line naming the interpretation it follows, which you can then confirm or correct.